Routing the same no-reasoning request to Claude Opus 5, Claude Haiku 5.5 and Claude Sonnet 5.5 takes more than swapping the model ID on the Messages API. The effort cap doesn't vary, because none of the three lets thinking be off above `high` effort. What varies is the off value in `thinking.type`. For Opus 5 and Haiku 5.5 it is `disabled`, while Sonnet 5.5 is the odd one out and needs `between_tools`.